**No mandatory blueprint or vendor**

Fatima manages trust and safety at a hobby marketplace that is adding an assistant built on Anthropic's API. She has stalled her child protection planning while she hunts for an approved design and a list of suppliers that Anthropic insists on.

She can stop searching. Anthropic's child safety guidance for developers says that a child safety program has no single correct architecture, and Anthropic does not require any specific vendor or program. The viable approach depends on four things: the platform, its size, the surfaces where users can engage, submit or generate content, and the jurisdiction.

Fatima can begin by working through those factors for her marketplace, then draw on the shared guidance, tooling and reporting infrastructure that the field has developed. The choice of approach is hers, and so is the responsibility for implementing appropriate safeguards on the deployment.